**`left_click_drag` and the manual button members**

`left_click_drag`, a member of the Claude API computer use toolset `computer_toolset_20260801`, presses at `start_coordinate`, drags to `coordinate` and releases. Optional `text` supplies modifier keys.

```json
{
  "type": "tool_use",
  "id": "toolu_01Ed6j9VnA3yPw5rB8cQ2gSe",
  "name": "left_click_drag",
  "toolset_name": "computer",
  "input": { "start_coordinate": [200, 300], "coordinate": [600, 300] }
}
```

For drags it can't express, `left_mouse_down` and `left_mouse_up` press or release the left button at the current cursor position. Both take an empty input, `{}`, so the cursor is moved with `mouse_move` first.